**I want to test my Zoom Video SDK Flutter app on my actual phone, but my computer doesn't list it at all. What should I check?**

Look at the output of this ADB command:

```bash
adb devices
```

If it comes back empty, the Flutter troubleshooting guide in the Zoom plugin for Claude, under ADB connection issues with a physical device, says to verify two things. One is that USB debugging or Wireless debugging is enabled. The other is that the phone trusts the host, which is the computer you are developing on. For a wireless setup, the guide also notes that both `adb pair` and `adb connect` must be completed.